**Can a short command for my Claude Code plugin be written straight into plugin.json, or does each one need its own Markdown file?**

Either works, and you can mix the two. In the plugin manifest, `commands` can be an object whose keys are command names. Each definition uses `source` to point at a file or `content` to hold the command text inline:

```json
"commands": {
  "status": {
    "source": "./commands/status.md",
    "description": "Show the current deployment status"
  },
  "about": {
    "content": "Explain what the deploy-tools plugin provides.",
    "description": "Describe this plugin"
  }
}
```

Here `status` is read from `./commands/status.md`, while `about` needs no file at all. The file named by `source` has to exist, because a missing path makes `claude plugin validate` fail.